**Troubleshooting: a service is locked out after the IP allowlist was set up**

*Symptom.* An application that drives agents on Claude Managed Agents works from the office network but not from a batch server, and the trouble began after an organization admin set up the organization's IP allowlist.

*Likely cause.* The allowlist limits the IP addresses that your organization's requests can come from, and addresses left off it can be locked out. Compare the batch server's public address with the list that the admin entered.

*Does the allowlist fit at all?* It is optional. It is worth considering when you use the first-party Claude API and your requests come from fixed public IP addresses that you control. An organization whose addresses change does not meet the second condition.

*What protects the credentials either way.* How the application authenticates to the Claude API is a separate decision. Where you can, use a Workload Identity Federation rule that is enabled in one workspace only. If that isn't possible, use an API key scoped to one workspace.

*If you reach Managed Agents through a cloud provider.* The product is in beta, with the header `managed-agents-2026-04-01`, on four platforms: the Claude API, Amazon Bedrock, Claude Platform on AWS, and Claude Models on Google Cloud (Anthropic managed). The security advice does not carry over unchanged. On Amazon Bedrock, some settings are unavailable and others have different defaults, so check the differences first. With Claude Models on Google Cloud (Anthropic managed), learn how access through Google Cloud IAM works before you count on workspaces to limit access.